**`/artifacts`, `/apps/chat/projects` and the product dimension**

The `/artifacts` endpoint of the Claude API's organization analytics yields only four `product` values: `chat`, `claude_code`, `cowork` and `chat_cowork_unified` (Chat and Cowork unified). These are the surfaces that create artifacts, so `office_agent` does not occur there. The `/apps/chat/projects` endpoint goes further and does not support the product dimension at all. A request to it with a `product` entry in `group_by[]` or in `filter[]` is rejected.